**Tools that never showed up versus access that ran out**

When an agent on a self-hosted Claude Managed Agents server can't reach an external system, work out what went missing. Absent MCP tools suggest a connection that failed and wasn't attempted again; the server doesn't retry some failed MCP connections, and recovery might take a new session. Access that ended together with a token's lifetime suggests that the token endpoint's host was never allowed, which is the requirement for OAuth token refresh.